Counsel for a household-name snack brand has two complaints on her desk. In one, an unrelated business uses a similar name and the brand feels less unique. In the other, the name appears on something unsavory. She also wants to anticipate the other side's replies.

The trademark mode of the `infringement-triage` skill, in the ip-legal plugin of Anthropic's claude-for-legal repository, separates two kinds of dilution. Blurring is harm to distinctiveness, which is the concern in her first file. Tarnishment is harm to reputation, which is the concern in her second.

The skill lists four dilution defenses: comparative advertising, news reporting, fair use and non-commercial use. It also sets a fame threshold, under which the senior mark must be famous to the general consuming public. Claude flags these points in a triage for attorney review and does not conclude that dilution occurred.